A platform consultant named Tobias looks after three clients. One has a Claude Enterprise organization, one has a Claude Console organization, and the third is managed through a cloud provider. He would like a single script that keeps each client's list of permitted network addresses current.

The IP Allowlist API in the Claude API covers two of the three. It is in beta and is available to Claude Enterprise and Claude Console organizations. It is not available to organizations managed through a cloud provider, so the third client stays out of the script.

For the other two, Tobias calls Replace IP Allowlist, `POST /v1/organizations/ip_allowlist`, with the header `anthropic-beta: admin-ip-allowlist-2026-10-22`. If either organization is not enabled for this beta, its request returns `404`.